**The feed shows an event, but its proof is denied**

An event that your Activity Feed delivered should be provable in the Access Transparency transparency log, which is in beta. Being turned away with `400`, `401`, or `403` when requesting that event's inclusion proof is classed as a failed verification. Receiving a proof that belongs to some other position, so that its `leaf_index` disagrees with the request, is classed the same way. A scheduler sees either situation as exit status `1` from `axt-verify`.